The team behind a travel-planning app gets reference text from several places. Their own index supplies city guides before Claude is ever called. Popular queries such as "Lisbon in March" are stored from earlier lookups. An outside search vendor provides event listings, and the test suite uses a few fixed passages. They want sourced answers in every case.

All four cases suit one technique in the Claude Messages API: placing `search_result` blocks, each a piece of text with a `source` and `title`, directly in the user message. This top-level method is useful for content pre-fetched from your own search infrastructure, results cached from previous queries, material from external search services, and testing and development. In each of the team's cases the text is in hand before the request is sent. They set `"citations": {"enabled": true}` on every block, since citations are off by default. Managed Agents differs, taking search results only in tool results.